A climbing gym's membership bot runs partly on a Go service and partly on a Python admin script. When the agent pauses to ask permission for an action, both codebases need to pass along the manager's yes or no, and the developer keeps mixing up field names.

In Claude Managed Agents (beta), that answer is a `user.tool_confirmation` event. It carries the ID of the tool call event in `tool_use_id` and a `result` of `"allow"` or `"deny"`. In Python:

```python
client.beta.sessions.events.send(
    session.id,
    events=[
        {
            "type": "user.tool_confirmation",
            "tool_use_id": event.id,
            "result": "deny",
        },
    ],
)
```

Switching `"deny"` to `"allow"` approves the call. Spellings vary by SDK language. The ID field is `toolUseId` in Java, `toolUseID` in PHP, and `ToolUseID` in C# and Go. C# and Go also capitalize the result field as `Result`, so the gym's Go service uses `ToolUseID` and `Result`.